**"Recurring failures move upstream" (Claude Code Migration Kit)**

"Recurring failures move upstream" is a standing rule in the CLAUDE.md of Anthropic's Claude Code Migration Kit. Fixing one instance of a failure is fine. Once Claude has seen the same failure twice more, it should stop fixing instances and do three things: write up which rule produced the failure, queue the amendment to the rulebook (the migration's file of rules), and propose regenerating the slice that the rule touched.